**Questions and answers on kicking off Claude Managed Agents sessions (Python SDK)**

*May I send a message and an outcome together to start a session?*
No. A session is started by a `user.message` event or by a `user.define_outcome` event, and never by the pair. The outcome event is the form that comes with a rubric, a list of criteria that the harness uses to grade the agent's work.

*How many iterations does an outcome allow?*
That is set by `max_iterations` on `user.define_outcome`. The field is optional. Leaving it out gives 3, and it can go no higher than 20.

*What should a text rubric contain?*
Criteria that can be checked, for instance as a Markdown list in a string. A pricing report might require exactly one `report.md` under `/mnt/session/outputs/`, a source URL behind each claim, and a summary table giving every competitor its own row. It might also require prices that are current as of the run date, with each row saying where it was read, and no leftover placeholder text, TODOs or empty sections.

*If I start with a message, when do I open the event stream?*
Before sending. The stream delivers only events that occur once it is open, so opening it late loses the earlier ones from that stream. This ordering is called stream-first:

```python
with client.beta.sessions.events.stream(session_id=session.id) as stream:
    client.beta.sessions.events.send(
        session_id=session.id,
        events=[{"type": "user.message", "content": [{"type": "text", "text": "Review the auth module"}]}],
    )
    for event in stream:
        print(event.type)
```